An executive assistant, Marguerite, uses Claude every day to tidy slides and spreadsheets through her company's cloud connection. When she tries it on her inbox, her messages fail, though the same connection worked in Excel minutes earlier.

Claude for Outlook supports fewer models than Claude for Excel, PowerPoint, and Word. It needs one of these available on the connection path:

* a Claude Opus model at version 4.7 or later
* a Claude Sonnet model at version 5 or later

A newer model in another family doesn't meet the requirement. A company offering only Claude Sonnet 4.6, for example, falls short for Outlook. This is why a Claude for M365 connection through Amazon Bedrock, Vertex AI, Microsoft Foundry, or an LLM gateway can work in the other Office apps and fail in Outlook. Marguerite should ask IT whether a qualifying Opus or Sonnet model is available.